An unreadable control, an inapplicable control, and an information-only control all end up in the same place in claude.ai Security posture: none of them is judged as passing or failing. This holds after someone attests, meaning records a statement of how the organization stands on that recommended setting or practice. A tool consuming current results through the Compliance API recognizes these unrated controls by the result `descriptive`, labeled Descriptive.